**Checking which context management strategies ran**

After a call to the beta Messages API, an application may need to see which context management strategies were applied while the request was processed, for example an edit that cleared tool uses or thinking turns. The response message reports this in a dedicated field, which can be null, so code should check before reading from it. That field is `context_management`, typed as `BetaContextManagementResponse`.